Nine platforms have a dedicated Zoom Video SDK guide in one Claude skill. A developer building a custom video session can target the browser (Web), mobile (React Native, Flutter, Android, iOS), desktop (macOS, Windows), a game engine (Unity) or a headless bot (Linux) and find a matching guide. All of them are linked from `build-zoom-video-sdk-app`, the Video SDK skill of the Zoom plugin, which lives in `partner-built/zoom-plugin` within the anthropics/knowledge-work-plugins repository.